**Picking a reference by where the skill lives**

The location of a skill determines what you write under `skills` in a Claude API agent file. One stored in your project is named by relative path, or several at once by glob. One hosted on GitHub is named by a `https://github.com/<owner>/<repo>/tree/<branch>/<dir>` URL. One that your files don't manage is named by its `skill_...` ID. Everything else is forwarded to the API verbatim:

```yaml
skills:
  - ../skills/pr-summary
  - {type: anthropic, skill_id: xlsx}
```

These entries are processed by `ant apply` in `ant` CLI 1.30.0 or later.